**`mcpPersistentAlwaysAllowEnabled`**

`mcpPersistentAlwaysAllowEnabled`, set to `false` in Claude Desktop on 3P, makes Claude ask before it uses the read-only MCP tools that otherwise run without a prompt, on every server. Auto mode and bypass permissions mode are exceptions. Built-in web searches need approval as well. In the Claude tab, Claude no longer uses the standing approvals that users gave for other tools. Scheduled tasks stop using those approvals too, unless `mcpScheduledTaskApprovalLifetimeDays` is `1` or more. To cover the read-only tools from the start, set the key before devices update.